Finding out which version of an Agent Skill is newest, when the Skill was created, or what name it displays takes one Claude API call once you have the Skill's ID. Those answers come back as `latest_version_id`, `created_at` and `display_name`. Python SDK users pass the ID as `skill_id` to `client.skills.retrieve()`:

```python
client = anthropic.Anthropic()

skill = client.skills.retrieve(skill_id="skill_01AbCdEfGhIjKlMnOpQrStUv")
print(skill.latest_version_id, skill.created_at, skill.display_name)
```